`-p` runs of Claude Code, which are non-interactive, and Agent SDK sessions show no notice when OpenTelemetry variables in project or local settings are ignored. Since Claude Code starts ignoring that group in v2.1.282, check after upgrading that your telemetry collector still receives data. If it doesn't, move the variables to a place that is honored: user settings (`~/.claude/settings.json`), managed settings, the job's environment, or a file passed with `--settings`.